**Token counting or prompt caching: which one do I want?**

*I resend a long set of instructions with every request. It's slow and pricey, and I also worry about prompts getting too big.*

You've described two problems, and Claude Platform has a feature for each. For the repeated instructions, use prompt caching, which caches prompt prefixes (the opening part that stays the same) to reduce cost and latency on repeated prompts. For the size worry, use token counting, which estimates how many input tokens a prompt contains before you send it. That number helps you keep prompts within the model's context window and stay within your usage tier's limits. Neither replaces the other: counting applies no caching logic, and caching occurs only during actual message creation.